A brand manager coordinates offices in several countries that share one photo library. The captions exist in only one language, and colleagues abroad struggle to read them.

Wedia's digital asset management system addresses this with Claude. The system can automatically generate image descriptions in over 20 languages, which better serves multinational enterprise clients. Anthropic's case study on Wedia Group says that Claude's multilingual capabilities were a key factor for the company.

Captions and metadata, the descriptive information attached to an image, can also be translated. Olivier Grenet, Wedia's CTO and co-founder, explained: "Claude allows all this information to be brought together in several languages. The translation tools provided through Claude automatically translate the caption and metadata into multiple languages."